**Claude apps gateway sign-in and other Claude Code logins**

A Claude apps gateway sign-in replaces a Claude for Teams or Enterprise login in Claude Code; the two are not combined. Claude apps gateway is the self-hosted service through which developers authenticate with their corporate identity provider to reach the organization's model provider. Claude Code uses one sign-in at a time, so a developer who signs in to the gateway is working under that gateway session rather than under a Teams or Enterprise login.